**Keeping empty advice out of an iterated prompt**

A prompt that is revised over many eval rounds can collect filler gradually, because each added sentence sounds sensible when read alone. A line such as "think step by step" or "be careful" has no operational content, and neither platitudes nor descriptions of default behavior earn a place in the change. When hill-climbing a Claude-powered app against an eval (the `/claude-api hillclimb` loop), such text is removed from each proposal before any file is edited, round after round without skipping. This step is called the de-fluff pass.